Two hours is the lifetime of the Zoom Meeting SDK signature in one server-side example: `exp` and `tokenExp` are set two hours after `iat`, which is backdated 30 seconds. The payload also carries `sdkKey`, `role` parsed as an integer, and `mn`, the meeting number with non-digits removed:

```javascript
mn: String(meetingNumber).replace(/\D/g, ''),
role: parseInt(role, 10),
```

The token is an HS256 JWT that the `jsrsasign` library signs with `ZOOM_SDK_SECRET` using `KJUR.jws.JWS.sign`. This Node.js example belongs to the `build-zoom-meeting-sdk-app` skill in the Zoom plugin of Anthropic's knowledge-work-plugins repository.